# Troubleshooting quiet failures in self-hosted Claude Managed Agents

Some session problems in self-hosted Claude Managed Agents don't announce themselves. Each entry below starts from what you observe.

**Claude answered, made a tool call, and nothing followed.**
No worker may be polling the session's environment. A worker is the process that runs tools such as `bash`. Replies still arrive without one, but the first call that needs a worker waits and shows no error. Get a worker polling that environment; the session resumes when the worker runs the call. Memory stores that fail to mount also stall a session.

**A `bash` call was denied and nobody was asked.**
Under the `always_ask` permission policy, the server denies a command that contains invisible or control characters, because some of them can hide text. Suspect Windows line endings or pasted non-breaking spaces. Have the agent write such characters as escape sequences.

**The session runs, but an MCP server's tools aren't there.**
An unreachable MCP server doesn't stop the session. Fix the connection or authentication failure, and for a server inside your network, check that private addresses are allowed. Then send a message, which triggers a retry for most failed connections. If the tools don't return, start a new session, as certain failures are never retried. Following a `401` error, attach a vault with the MCP server's credential to that new session.

**The sandbox lacks a repository.**
Search the session for a `session.error` event, which a failed clone produces, and fix the cause that it names. With no such event and a sandbox image that you build yourself, verify that the image runs `cma-with-repositories`, the script that clones the session's repositories, before the worker.